# Field guide to notices and suggestions from Claude Tag

Claude Tag, the Claude app for Slack channels, sometimes posts a message about its own configuration in place of an answer. Each entry below gives the trigger and the setting behind it.

**An admin has blocked Claude here.** The channel's name matches an entry in **Blocked channel patterns**. Claude posts this when it's added or @-mentioned, and apart from that it neither reads nor responds, except in some Enterprise Grid setups. Inviting it doesn't lift the block.

**Claude doesn't respond in channels that include guests.** The channel has a Slack guest, and **How should Claude work in channels with guests** is at its default, **Restrict**. The short notice answers a mention and links to the setting.

**How Claude responds while guests are present.** The first guest has just joined a channel where Claude had been replying, and the guest setting is **Restrict** or **Channel only**. The notice spares members from inferring the change from silence or a different answer.

**Back to the channel's usual setup.** The last guest has left, under the same two values.

**Suggested channels.** This one arrives as a direct message, about once a week, to the person who connected the workspace. It proposes public channels to add Claude to. Selecting **Stop these suggestions** in any of these messages ends them.

**No message at all.** In a Slack Connect channel, which is shared with another company, Claude posts neither the blocked-channel notice nor the **Restrict** notice. The guest arrival and departure notices are absent there too, and in channels shared across workspaces.